**Q: How do I tell which skills were loaded for a request, and which version of my own skill actually got used?**

Read `container.skills` in the Claude Messages API response. `container` is non-null when a container tool such as code execution was used, and its `skills` field lists the skills loaded in that container, or is null.

Every entry in the array has three fields. `type` is either `"anthropic"` or `"custom"`. `skill_id` is a string identifying the skill. `version` is a string of 1 to 64 characters that holds the resolved version. For a skill whose `type` is `"custom"`, that resolved version is a skill version ID, so find your entry by `skill_id` and read its `version`.